**A ready-made request with blanks to fill in**

Support lead Amara notices her agents typing nearly the same paragraph to Claude whenever they want a long document condensed, changing only the text and the desired length. She asks her developer whether staff could pick that request from a menu instead.

A Model Context Protocol (MCP) prompt does this. A prompt is a parameterized message template, meaning fixed wording with arguments slotted in. The host application surfaces it as a slash command or menu item. The user picks it and fills in the arguments, and the resulting messages land in the conversation.

For Amara's team, the developer defines a `summarize` prompt with the arguments `text` and `max_words`, like the example in Anthropic's `build-mcp-server` skill. An agent selects it and supplies those values. Prompts are user-controlled, so the agent is the one who starts it.